A landscaper finishes a site visit and needs to get a quote out before the weekend. She has only a few minutes between jobs and wonders what she really has to check before the customer sees it.

Anthropic's Small Business plugin, kept in the GitHub repository anthropics/knowledge-work-plugins, includes a skill called proposal-builder. The skill has an output template for the review message that Claude shows the business owner alongside a drafted proposal. The template starts from one premise: "The owner checks two things before sending: the price and the scope." It tells Claude to structure the review around those two checks, "then get out of the way."

For the landscaper, the message opens with the total and how it was priced. The comparables, open assumptions and risks follow, and one question about sending closes it.